**Claude Tag for monitors and alerts**

Claude Tag watches monitoring dashboards and alert channels in Slack on behalf of operations and on-call teams. It works in two ways: it can check connected dashboards on a schedule, or it can investigate alerts as they arrive. Either way, the team sees one line per issue. Requests are written as Slack messages that mention `@Claude`, and the channel must have a Monitoring connection such as Datadog, Sentry or PagerDuty so that Claude can read dashboards and alert state.